An inventory assistant for a warehouse runs on Claude Sonnet 5.6. Its developer notices that a brief remark like "Looking that up" arrives as ordinary text, while longer explanations before a stock lookup show up in a different kind of block.

This split is expected on Claude Opus 5.6, Claude Sonnet 5.6 and Claude Sonnet 5.5. On those three models, a note that runs longer than a sentence or two becomes a progress update, which is a note before a tool call delivered as a `thinking` block. Shorter remarks remain `text` blocks.

To show everything Claude says along the way, the interface should render both kinds: the `text` blocks and the `thinking` blocks that hold update text. Progress updates are in beta. Setting thinking `display` to `"updates"` with the `thinking-display-updates-2026-08-18` beta returns their text.